**Finding the event, session, user, computer and version in Claude Code telemetry**

To filter Claude Code's OpenTelemetry log records by event in an organization's collector, match either the body, which is the full name such as `claude_code.hook_registered`, or the `event.name` attribute, which drops `claude_code.`. The session is in `session.id`. The person can be traced through `process.owner` or `enduser.id`, and the latter is missing when **End-user attribution** is off. The computer and the Claude Code version sit on the resource, as `host.name` and `service.version`. Getting `host.name` takes Claude Code 2.1.336 or later and the `env` entry `"OTEL_RESOURCE_INCLUDE_HOST": "1"`.